**If the server certificate renews, can the CA be ignored? (Claude Enterprise MCP tunnel)**

*Helm handles our cert renewal, so I'm treating certificates as solved forever. Anything I'm missing?*

The certificate authority (CA). The Helm chart schedules renewal of the 90-day server certificate, but the CA that signs that certificate has its own lifetime. When the tunnel stack's setup component creates the CA, it's valid for 5 years, and requests fail after it expires.

You replace the CA yourself, and doing so requires a new setup token from an Owner. Check for room beforehand: a tunnel holds at most 2 CA certificates that aren't revoked, and an expired one still occupies a place. At that limit, claude.ai shows "Limit of 2 certificates reached", or setup fails.